`entra_sso`, `graph_client_id`, `graph_cloud`, `entra_scope`, and `gateway_auth_source` are manifest-only keys in Claude for M365. An ID token claim from an extension attribute cannot set them, and neither can a bootstrap endpoint's response. The rule holds whether the add-in signs in through Anthropic's Microsoft Entra application or through your own registration. When Anthropic's application is in use, `bootstrap_url` has to remain in the manifest as well.